A communications officer at a university already drafts most of her work in an AI chat window. This week she needs three social media graphics and a mockup for an event page, and she can't tell whether a dedicated design product would do better than the chat she is used to.

That comparison is a stated topic of Anthropic's on-demand webinar "Getting Started with Claude Design". The part on when to use Claude Design explains where the product beats a general chat tool for four kinds of work: decks, one-pagers, social graphics and mockups. It also explains where Claude Design doesn't beat a general chat tool, so the session isn't limited to the favorable cases. Her two tasks, social graphics and a mockup, are both among the four named, which makes that part of the webinar the one to watch first.